Desktop commands in the Hardware Buddy BLE Protocol are JSON objects with a `cmd` field, sent by the Claude desktop app to a connected device. Four of them are listed below together with what they do and the reply the device sends back.

| Command | Effect | Reply |
| --- | --- | --- |
| `{"cmd":"status"}` | no payload | a status response |
| `{"cmd":"name","name":"Clawd"}` | sets device display name | `{"ack":"name","ok":true}` |
| `{"cmd":"owner","name":"Felix"}` | sets owner name | `{"ack":"owner","ok":true}` |
| `{"cmd":"unpair"}` | erases stored BLE bonds | `{"ack":"unpair","ok":true}` |